**We have months of production logs for our Claude app. Can I take the median token count from those to budget an eval run?**

Those logs are the wrong basis for the budget. Estimates from historical-log surveys and dataset medians are routinely 2-4× off, because they don't reflect the mode flags, cache state, agentic turn count, or retries that the eval actually runs with.

Run a pilot instead: the real eval runner on a handful of inputs, or on the full set if that is cheap. Derive the cost estimate from the `usage` data recorded on those pilot rows, and only from that. Check first that `usage` is present and non-trivial on the pilot rows, since an estimate built on missing or zero token counts is no better than a guess.